After a response asks for a tool with a `tool_use` block, an agent on a Claude API message thread (beta) doesn't upload the history again. It sends a `user` message with the matching `tool_result` blocks. An ordinary follow-up question travels the same way, as a `user` message holding the next turn. This new-messages-only request, which usually opens with such a `user` message, is the thread's continue request, marked `"type": "continue"` in the `thread` field.